**Q: I think I pasted the same wallet twice into the list I'm importing to Tres with Claude Code. Will it quietly keep the first one and drop the second?**

It won't choose for you. The tres-wallets-upload skill, which belongs to the TRES Finance plugin for Claude Code, tells Claude to mark both rows as errors when a batch contains a duplicate wallet. You then have to remove or fix one of the two. This rule covers duplicates inside the batch you are uploading. A wallet that matches one already stored in Tres Finance is a different case, which the skill flags as a yellow warning and lets through.